**Keeping a booking's full email history in itinovo**

So that the Communications tab of a booking in itinovo, the travel-industry CRM, contains the whole history with a client, the emails exchanged with that client can be recorded on the booking. They may sit in Outlook, Gmail or another mailbox, and the mailbox's own connector is what finds them. In the itinovo CRM plugin for Claude, the skill responsible is log-client-emails.